A nurse has just arrived in a new country for a hospital job. Colleagues keep mentioning offices to visit and numbers to apply for, and she cannot tell what has to happen first.

The Basic Docs plugin on the Claude marketplace includes basicdocs-moving, which covers the first steps after moving to a country or a city, in order. The listing gives them as registering an address, the tax number, health insurance and the residence permit. Each step is drawn from the agency's own page. With the plugin added to Claude, the nurse can ask about her move and follow that ordered sequence, beginning with the address registration. The listing states that Basic Docs is not legal advice and hands nothing in, so filing with each agency is left to her.